Marta is a novelist who has spent a whole afternoon revising chapters with Claude in one chat. Her habit from other tools is to stop every so often, copy out a summary by hand, and paste it into a fresh conversation before the old one fills up. Claude can do that work for her through automatic context management. The context window is the amount of information Claude can work with in a single chat, and when a conversation gets close to that limit, Claude summarizes the earlier messages and carries on, so she is interrupted less often. The condition is that code execution must be enabled; without it, the feature doesn't run. She should know that long chats that trigger summarization use more of her usage limit, and that rare cases, such as a very large first message, can still hit context limits.